**Claude Fable 5.2 specs and price?**

Claude Fable 5.2 costs $8 per million input tokens and $40 per million output tokens at base prices. Its context window holds 1M tokens, and its maximum output on the synchronous Messages API is 128K tokens. Thinking is adaptive and always on, meaning that Claude Fable 5.2 decides how much to think, steered by the effort parameter. That parameter defaults to `high` for this model on the Claude API. The reliable knowledge cutoff, the date through which its knowledge is most extensive and reliable, is June 2026.